VideoDB's connector for Claude has a tool list that includes four names containing `rtstream`: `connect_rtstream`, `create_rtstream_index`, `create_rtstream_alert` and `export_rtstream_recording`. The list also contains `create_event`. For collections and indexes, the marketplace listing shows `create_collection`, `create_index` and `aggregate_index` among the connector's tools.